Skills, in the Claude for Excel and Claude for PowerPoint add-ins, turn a complete workflow into a one-click action. Anthropic gives two examples: someone on a team figures out the right way to run a variance analysis, or the right way to compose a client deck using the firm's template. Saving that process as a skill makes it instantly repeatable in the future.